Design system setup on Claude Team and Enterprise plans is a one-time job for a designer or brand owner. After that person sets up the design system, which holds the brand's colors, typography, components, and layout patterns, everyone's work picks it up. Two conditions apply before starting: Design systems must be on for the organization, and an owner may have limited who can publish a design system or set the default. The feature is in beta.